# Base Prices and Cache Reads Across Claude Models

Prompt caching on Claude Platform has two kinds of charge: writing content into the cache and reading it back. Prices are quoted per million tokens (MTok). For Claude Sonnet 5, a legacy model whose base prices are $2 for input and $10 for output, a 5-minute cache write costs $2.50 / MTok, a 1-hour cache write costs $4 / MTok, and a cache read costs $0.20 / MTok.

That read price is one tenth of the model's input price, but the fraction depends on the model. Claude Sonnet 5 charges 10%. Claude Opus 5.6, Claude Opus 5.5, Claude Sonnet 5.6 and Claude Sonnet 5.5 charge 5%. Claude Fable 5.2, Claude Mythos 5.2, Claude Fable 5.1 and Claude Mythos 5.1 charge 2.5%.

Multiplying each base price by its rate shows why a ranking by base price does not predict cache read cost:

| Model | Input / output per MTok | Read rate | Cache read per MTok |
| :-- | :-- | :-- | :-- |
| Claude Fable 5.2 | $8 / $40 | 2.5% | $0.20 |
| Claude Opus 5.6 | $4 / $20 | 5% | $0.20 |
| Claude Sonnet 5.6 | $2 / $10 | 5% | $0.10 |
| Claude Sonnet 5 | $2 / $10 | 10% | $0.20 |

Fable 5.2 lists an input price four times that of Sonnet 5, yet the two charge the same for a cached read. Sonnet 5.6 shares the base price of Sonnet 5 and halves the read cost. Claude Haiku 5.5, the remaining model in the current lineup, has base prices starting from $0.10 / $0.50.

The Batch API offers a different saving, taking 50% off input and output on Claude Sonnet 5.